**Q: Two code samples, both claiming to do Claude prompt caching. One passes `cache_control` as an argument to `messages.create`, and the other buries it inside the system prompt. Which one is wrong?**

Neither is wrong, because the Claude API has two ways to turn on prompt caching. The first sample uses automatic caching: `cache_control` is a top-level request parameter, and the API caches the last cacheable block in the request. That approach is the recommended one. The second sample uses manual cache control: `cache_control` is attached to specific content blocks, which gives fine-grained control. In the Python SDK, the two forms look like this:

```python
# Automatic (recommended): top-level argument
cache_control={"type": "ephemeral"}

# Manual: on a specific block
system=[{"type": "text", "text": "You are an expert on this large document...",
         "cache_control": {"type": "ephemeral"}}]
```

Start with automatic caching, and choose manual control when you need to select the block yourself.